**Advisor tool platform list**

The advisor tool, which lets a lower-cost executor model consult a higher-intelligence advisor model mid-generation, supports three platforms:

- Claude API: beta
- Claude Platform on AWS: beta
- Claude Models on Google Cloud (Anthropic managed): beta

Its status is the same everywhere, and requests include the beta header `advisor-tool-2026-03-01`.